Who should be paged when a karaoke venue's playlist-suggestion bot starts returning HTTP 402? The developer who gets the alert finds nothing wrong in the code, because this status concerns the account's payments.

In the Claude API, 402 comes with the error type `billing_error` and means there is an issue with billing or payment information. Where to look depends on how the venue accesses Claude:

- In general, check the payment details in the Claude Console at https://platform.claude.com.
- On Claude Platform on AWS, check the payment details in AWS Marketplace instead.

A useful change to the bot's monitoring is to route `billing_error` alerts to whoever manages payments, with a note in the alert that says whether this deployment is billed through the Claude Console or AWS Marketplace.